The `%pip install` line in the Claude Cookbook guide "Text to SQL with Claude" (published September 23, 2024) installs the five Python packages that the notebook depends on: `anthropic`, `pandas`, `voyageai`, `matplotlib` and `seaborn`.

```
%pip install -q anthropic pandas voyageai matplotlib seaborn
```

After the command runs, a note warns that the kernel may need to be restarted before the updated packages can be used. This is the first step of the guide's setup.